**Timeline of a proposal in the proposal-builder skill**

Anthropic's small-business plugin includes the proposal-builder skill, whose pricing method gives Claude instructions for each stage of a quote's life.

**While the price is drafted.** Claude starts from a comparable, a similar past job, and writes out the arithmetic. In the method's example, a four-unit rooftop job at USD 3,550 per unit prices a five-unit job at USD 17,750, and a USD 900 allowance for harder access to a lower roof brings it to USD 18,650. The owner's review then comes down to agreeing or adjusting one number.

**While the offer is shaped.** If the customer's budget is unclear, two or three pricing tiers work well, and more than three cause paralysis. The recommended option serves as the anchor, labeled as such with a one-line reason. Any option that the owner would not actually want to carry out stays off the proposal, because a cheap tier with a bad outcome hurts the owner when it is chosen.

**Before it reaches the customer.** Claude flags terms that are weaker than the owner's usual ones. A 25% deposit on a proposal from an owner whose standard is 50% should be said out loud at this stage.

**After it is sent.** Claude records the outcome as won, lost or no response, along with the final price and the reason if it is known.

**At the next quote.** A won proposal now serves as a comparable. A lost one is counted as equally valuable: knowing that USD 18,650 lost the Ridgeline job to a competitor at USD 16,000 is what sharpens the following quote. According to the method, nothing else in the plugin captures this record, and owners almost never track it themselves.